**Permission rules in `managed_settings.settings`**

`managed_settings.settings`, the opt-in attribute (`OTEL_LOG_MANAGED_SETTINGS=1`) of Claude Code's `claude_code.managed_settings_resolved` OpenTelemetry event in v2.1.274 or later, exports a `permissions.allow`, `permissions.deny`, or `permissions.ask` rule as its tool name with the content redacted. This applies when the tool is built into the running Claude Code version or is an `mcp__` reference such as `mcp__jira__create_issue`. Any other rule is exported as `"[REDACTED]"`. Within the JSON string, the `permissions` key for a deny rule on the built-in `Read` tool appears as:

```text
"permissions":{"deny":["Read([REDACTED])"]}
```